Two questions help in picking a way to work with Claude. Is the goal still taking shape, or is the deliverable already clear? Will the work take a few exchanges, or does it involve many steps, many sources or a long running time? An unsettled goal explored over a few exchanges points to Claude Chat. A defined deliverable with multi-step, multi-source or long-running work behind it points to Claude Cowork.